Whether the OpenShell gateway really enforces what the prover proved can be tested without API access in the claude-quickstarts `openshell-policy/` demo. Four requests go out from a single throwaway sandbox, and the gateway's log should contain the four decisions the proof predicts. An absent decision points either to a gateway not enforcing the proof or to TLS interception on the host's egress, which prevents request-level logging. A retry against a plain-HTTP host uses `CHECK_URL=http://...`, and a failure there means distrusting proofs on that OpenShell version. This optional test is `make enforce-check`.